**This is my first time reporting a security bug, and it's in Anthropic's Rust SDK. What should I actually put in the write-up? I don't have a patch, so I'm a bit worried it'll look incomplete.**

A missing patch is fine. The security policy of the Anthropic SDK for Rust (the anthropics/anthropic-sdk-rust repository) asks reporters to include as much as they can of four things: a description of the vulnerability, steps to reproduce it, its potential impact, and a suggested fix if they have one. The fix is explicitly conditional, and the whole list is framed as "as much of the following as you can." Send the report to security@anthropic.com or through Anthropic's HackerOne submission form rather than a public GitHub issue.